After turning on web search for her organization, Farah, a desktop support technician, starts drafting a ticket to roll the change out to several hundred laptops overnight.

She can close the ticket. Changes saved on the **Config** page in Claude for Government, where administrators set product behavior for the people they manage, do not need to be pushed. Claude Desktop checks for changes at launch and also while it runs.

When a change needs a restart, Claude Desktop asks members to restart. Farah's part is to save the setting on Config, under **Settings** in the web portal, and perhaps to tell staff that a restart prompt may appear.